**Coming from the Messages API, I returned a `tool_result` block with `tool_use_id`. Same thing for custom tools in Claude Managed Agents?**

The names are different. In Claude Managed Agents (beta), you answer an `agent.custom_tool_use` event by sending a `user.custom_tool_result` event. The linking field is `custom_tool_use_id`, and its value is `event.id`. The arguments for your function come from `event.input`. In Python, given a `client`, a `session` and its open event `stream`:

```python
def get_weather(city: str) -> str:
    return f"{city}: 18°C, clear"


for event in stream:
    if event.type == "agent.custom_tool_use":
        result = get_weather(**event.input)
        client.beta.sessions.events.send(
            session.id,
            events=[
                {
                    "type": "user.custom_tool_result",
                    "custom_tool_use_id": event.id,
                    "content": [{"type": "text", "text": result}],
                }
            ],
        )
```

There is no history array to append to, because the session stores history server-side.